**I'm scheduling launch day. How much lag should I budget for the Continue with Claude dialog box, in both directions?**

**Answer:** About 2 hours each way. For sign-up from your connector (part of the Signing in with Claude beta), the dialog box reaches your users within about 2 hours of the connector's status reading **Live** in the Claude Console. Have someone ready to test from your listing as soon as it appears.

Rolling back goes through people: you contact Anthropic support to turn the dialog box off, and turning it off also takes about 2 hours. Your rollback plan should allow for that delay.